# Choosing the Create a Vault request for your platform

A vault in the Managed Agents beta can be created on the Claude API, on Claude Platform on AWS, or on Google Cloud (Anthropic managed). The JSON body is the same in all three cases. The URL, the authentication and the place of the workspace ID depend on the platform.

**Claude API.** Post to `api.anthropic.com` with your API key as a bearer token:

```bash
curl https://api.anthropic.com/v1/vaults \
    -H 'Content-Type: application/json' \
    -H 'anthropic-version: 2026-10-21' \
    -H 'anthropic-beta: managed-agents-2026-04-01' \
    -H "Authorization: Bearer $ANTHROPIC_API_KEY" \
    -d '{"display_name": "Example vault", "metadata": {"environment": "production"}}'
```

**Claude Platform on AWS.** Post to `https://aws-external-anthropic.$AWS_REGION.api.aws/v1/vaults`. Sign the call with curl's `--aws-sigv4 "aws:amz:$AWS_REGION:aws-external-anthropic"` and `--user "$AWS_ACCESS_KEY_ID:$AWS_SECRET_ACCESS_KEY"`. Add the headers `x-amz-security-token: $AWS_SESSION_TOKEN` and `anthropic-workspace-id: $ANTHROPIC_AWS_WORKSPACE_ID`.

**Google Cloud (Anthropic managed).** Post to `https://claude.googleapis.com/v1/projects/$ANTHROPIC_GOOGLE_CLOUD_PROJECT/locations/global/workspaces/$ANTHROPIC_GOOGLE_CLOUD_WORKSPACE_ID/invoke/v1/vaults`. Authenticate with the header `Authorization: Bearer $(gcloud auth application-default print-access-token)`. Here the workspace ID is a segment of the URL path.

The AWS and Google Cloud requests also carry `anthropic-version: 2026-10-21` and `anthropic-beta: managed-agents-2026-04-01`, just as the Claude API request does.

The Create a Vault endpoint defines three headers, each of them optional: the string `anthropic-version`, the string `anthropic-workspace-id`, and `anthropic-beta`, which takes an array of AnthropicBeta values. Among the three requests above, the AWS one is the only one that sends `anthropic-workspace-id`.